**Best practices shown by unsplash-chatbot**

unsplash-chatbot, Zoom's Team Chat sample that searches for images through the Unsplash API and stores data in a database, is credited with four best practices by the Team Chat samples reference in the Zoom plugin (Anthropic's knowledge-work-plugins repository). The first is handling API rate limiting. The second is error handling for external APIs. The third is database connection pooling, and the fourth is user data privacy.